The Canva plugin is an entry in the Claude plugin marketplace, found at claude.com/marketplace/plugins/canva. It connects Claude to Canva's MCP server, and through that connection a user can create, edit, review, resize and brand-check Canva designs in natural conversation. The connection is a stated requirement: the plugin needs to be connected to the Canva MCP server. Its marketplace listing describes the purpose as bringing a Canva design workflow into Claude.